**Q: I hit my claude.ai usage limit mid-task in Claude Code. Can I be told when it picks the work back up?**

Yes, with a `Notification` hook whose matcher is `quota_auto_resume_fired`. It requires Claude Code v2.1.234 or later. The hook's shell command runs when Claude Code continues a task that a claude.ai usage limit had paused.

```json
"matcher": "quota_auto_resume_fired"
```

The continuation can come at the limit's reset, or earlier. It comes earlier when something you do in Claude Code during the wait makes usage available again, such as adding usage credits, upgrading your plan, or switching models. That early continuation is subject to a model-setting exception, so don't count on it in every case.